"In what order do I do this?" asks the platform engineer for a museum's collection-search assistant, who has a change ticket to fill in. The signer of the certificate that he provided at install time expires soon. The assistant uses a Claude Enterprise MCP tunnel, and a supplied server certificate (`serverCertSecret` on Helm) has its own procedure for replacing the certificate authority (CA).

He prepares first, which includes having an Owner and room under the tunnel's limit of two CAs. Then the ticket reads:

1. Record the old CA's fingerprint.
2. Create the new CA.
3. Add it to the tunnel with an Owner.
4. Deploy a certificate from the new CA.
5. Stop serving the old certificate.
6. Test the tunnel.
7. Revoke the old CA.

Revocation is last because any install still on a revoked CA fails requests immediately.